Assembled Assist, the Claude-powered support agent and copilot made by Assembled, has a multi-model architecture, which means it can work with more than one AI model. Anthropic's case study of Assembled says this design enables seamless failover during outages. The same list of capabilities also includes a secure failover architecture, whose stated purpose is enterprise reliability.